`messageStream.finalMessage()` returns the completed message for one turn of a streaming beta tool runner in the Claude TypeScript SDK, including `stop_reason`, the field that says why the turn ended. Await it after each turn and look for three cases: `max_tokens` on a turn with a `tool_use` block, `refusal`, and `schema_enforcement_failed`. Releases of `@anthropic-ai/sdk` before 0.121.0 run that turn's tools anyway, so the application has to stop the loop itself.

```typescript
for await (const messageStream of runner) {
  for await (const event of messageStream) { /* handle events */ }
  const message = await messageStream.finalMessage();
  if (message.stop_reason === "refusal") break;
  // also check max_tokens with tool_use, and schema_enforcement_failed
}
```